**The Zoom JWT app type**

The JWT app type on Zoom Marketplace is deprecated, as the authentication-flows guide of the partner-built Zoom plugin for Claude notes. The deprecation is limited to that app type. It does not affect JWT token signatures used in other places, and the guide names the Zoom Video SDK as one example of such a use. Server-to-Server OAuth is the migration path the guide gives for the deprecated apps.